**Granting members' requests for a connector from a script**

To grant what members of a Claude Enterprise organization asked for without opening claude.ai, send an empty POST that names the directory connector in the URL:

```bash
curl https://api.anthropic.com/v1/organizations/connector_requests/$DIRECTORY_CONNECTOR_ID/approve \
    -X POST \
    -H 'Content-Length: 0' \
    -H 'anthropic-version: 2026-10-21' \
    -H 'anthropic-beta: ce-connectors-2026-09-16' \
    -H "Authorization: Bearer $ANTHROPIC_API_KEY"
```

The bearer token must be an Admin API key that holds the `write:connector_requests` scope, and omitting the `anthropic-beta` header yields a `404`. This is the Approve Connector Request endpoint of the beta Connectors API, which is closed to Claude Console organizations and to organizations with HIPAA readiness enabled.